OAuth authentication is one of two ways Claude Code authenticates with Anthropic's servers; the other is API keys. The two methods serve different purposes. OAuth is intended exclusively for purchasers of Claude Free, Pro, Max, Ultra, Team, and Enterprise subscription plans. Its design supports ordinary use of Claude Code and other native Anthropic applications.